A Claude Managed Agents session requires the ID of an agent and the ID of an environment, the place where the agent's tools run. When the beta Anthropic Terraform provider creates both resources, their `id` attributes hold those values. Terraform `output` blocks, named `environment_id` and `agent_id` in this example, make them available:

```hcl
output "environment_id" {
  value = anthropic_beta_environment.sandbox.id
}

output "agent_id" {
  value = anthropic_beta_agent.assistant.id
}
```